At a logistics company, Hannah is writing a small Dart program that colleagues will run from a terminal to rename batches of shipment files. It has to start other programs, send its output to the right place and signal clearly whether it succeeded. She has built Flutter screens before but never this kind of tool.

For this, the Dart and Flutter plugin for Claude includes the dart-build-cli-app skill, aimed at Dart command-line interface (CLI) applications. It covers five topics: architectural patterns, entrypoint structure, exit codes, stream routing and subprocess spawning. These match Hannah's questions: exit codes for signaling success or failure, stream routing for the output, and subprocess spawning for launching other programs. The skill is meant for tasks such as building CLI tools and console utilities. It comes with the plugin, which is listed in the Claude plugin marketplace.